Elena's team at an architecture studio runs an MCP server that exposes project data. MCP is the open standard her server uses to publish tools, prompts and resources. In her Python application she has written glue code that reshapes each of those items before using it with Claude, and the glue breaks whenever someone adds a new item.

The Anthropic Python SDK ships helpers for this translation. Version 0.84.0, released on 2026-02-25, added conversion helpers for MCP tools, prompts, and resources. All three kinds of item that Elena converts by hand were covered by that release. She should check the version her application pins, and if it is 0.83.0 or older, upgrade to at least 0.84.0 before replacing her glue code with the helpers.